**How to add a visual feedback loop to a Claude Agent SDK agent**

Visual feedback means showing an agent screenshots or renders of what it produced. Anthropic's article "Building agents with the Claude Agent SDK," dated September 29, 2025, says this can be helpful for visual tasks like UI generation or testing. The steps below follow its example of an email with HTML formatting.

1. **Capture the output.** Take a screenshot of the generated email.
2. **Return the image to the model.** The model then checks whether the visual output matches what was requested.
3. **Review four aspects.** Layout concerns whether elements are positioned correctly and spacing is appropriate. Styling concerns whether colors, fonts and formatting appear as intended. Content hierarchy concerns whether information comes in the right order with proper emphasis. Responsiveness concerns whether the result looks broken or cramped.
4. **Allow for the limit of one image.** Anthropic cautions that a single screenshot holds limited viewport information, which matters when judging responsiveness.
5. **Refine and repeat.** The purpose of the screenshot is both verification and iterative refinement.
6. **Automate the cycle.** An MCP server like Playwright can run the loop inside the agent's workflow. According to Anthropic, it can screenshot rendered HTML, capture different viewport sizes and even test interactive elements.

MCP stands for the Model Context Protocol, a way of giving agents standardized integrations to external services. Anthropic describes it as handling authentication and API calls automatically, so that tools like Slack, GitHub, Google Drive or Asana can be connected without the developer writing custom integration code or managing OAuth flows.